A construction document service, built in Ruby, sends large specification files to the Claude API. The worker reads each file fully into a string first, and its memory use jumps with every big upload.

File upload parameters in the Anthropic Ruby SDK accept several kinds of value, among them raw contents, a `StringIO` and a `Pathname`. Raw contents such as `File.read("/path/to/file")` work, but a `Pathname` suits this case better: it avoids paging a large file into memory, and it sends the file name too. Require the `pathname` library before using it.

```ruby
anthropic = Anthropic::Client.new
require "pathname"

file_metadata = anthropic.files.upload(file: Pathname("/path/to/file"))
puts(file_metadata.id)
```

The call returns file metadata, and its `id` field identifies the upload. Content that already sits in memory can still be passed directly or as a `StringIO`.